**Can staff give Claude a supporter's name and giving history?**

A fundraiser who wants help with work that involves who gave and what they gave can generally bring that information to Claude. Two things need to be true: the work happens in the nonprofit's own Claude account (Team or Enterprise), and the nonprofit's AI use policy permits it. Claude Academy's guidance for nonprofits says this of most donor and client information, though not all of it. Names and giving history are its examples of donor data that can go in, while health and disability details are handled separately.